**Which endpoint can rank by request count, and which by money?**

Ranking by request count or by a token measure is a job for the usage side of Claude's beta Usage and Cost Analytics API, and ranking by money belongs to the cost side. `GET /v1/organizations/analytics/usage` sorts on `total_tokens` when nothing is specified, and accepts `requests`, `output_tokens`, `uncached_input_tokens`, or `time` instead. `GET /v1/organizations/analytics/cost` falls back to `amount`, with `list_amount` and `time` as the alternatives. On either endpoint, the choice goes in the `order_by` parameter.